# Access control for Claude Managed Agents on Google Cloud

Claude Managed Agents is available in beta on Claude Models on Google Cloud (Anthropic managed). On this platform, Google Cloud IAM (Identity and Access Management) decides who has access. Two properties of that arrangement shape how you secure a deployment: how far a role reaches, and what happens when access is taken away.

## The reach of a role

An IAM role covers the Google Cloud project as a whole. Every workspace in the project falls under it, so a role cannot be used to confine a workload to one workspace. The unit of separation is therefore the project. Vaults, which hold the credentials that agents use, and workloads that are trusted to different degrees belong in different Google Cloud projects.

Consider a team with two agents: one reads public webpages, and the other changes order records using a credential from a vault. Placing them in two workspaces of a single project leaves both workspaces open to any role granted there. Two projects keep them apart.

## The limit of revocation

Removing Google Cloud access does not halt work that is already set in motion. A session that is running continues to run. A scheduled deployment, which starts sessions on a schedule, also carries on. Both have their own controls: a `user.interrupt` event begins the process of stopping a session, pausing a deployment prevents new scheduled runs, and archiving a deployment ends its schedule for good.